When a Claude Enterprise organization has added more Connectors (remote MCP servers for its members) than the Claude API's listing endpoint can list, `GET /v1/organizations/connectors` answers with HTTP status 400. Sending the same request again does not resolve the problem. The error code that marks this situation is `too_many_connectors`, found at `error.details.error_code` in the response body. The endpoint is in beta, and neither Claude Console organizations nor organizations with HIPAA readiness enabled can use it.